Deployment decisions for Claude Mythos 5 and for Claude Fable 5 are on record, next to the safety evaluations of both models. A developer who wants to know what was decided about deploying either model, and not only how it was evaluated for safety, can use a single link: https://www.anthropic.com/claude-fable-5-mythos-5-system-card. It leads to the system card that Anthropic publishes for the pair, Claude Fable 5 and Claude Mythos 5.